**Which error code means my `billing_policy` is wrong?**

*I switch on error codes everywhere in our Claude API client and want to add a case for bad billing settings in linked billing.*

There is no code to switch on. In the linked billing beta, two `billing_policy` mistakes come back as a plain `400 invalid_request_error` without one:

- **The beta header is absent.** Any request that sends `billing_policy` needs the `user-profiles-billing-2026-10-01` beta header. Add it.
- **A field is missing or invalid.** Correct `billing_policy` itself.

Other linked billing mistakes share that status and type, such as a malformed ID in the `anthropic-user-profile-id` header, so a codeless 400 doesn't prove that `billing_policy` is at fault. Requests that don't send `billing_policy` have no need for the beta header.